**We signed some ZDR terms with Anthropic a while back. Now the Verification Portal is offering to link our organization to another one. Should I click through both and unlink later if needed?**

Stop and ask your Anthropic account team, for two separate reasons. Having accepted zero data retention (ZDR) terms earlier means you might not need the Platform Zero Data Retention terms at all; the same goes for companies on Claude Platform with only non-promptable offerings. The link offer is its own reason to ask, because you can't undo a link yourself. Linking has consequences too: accepting the terms in one linked organization can also turn on ZDR in the others.